**Device flow limitation of `mcp-publisher login github`**

The interactive device flow of `mcp-publisher login github`, used to sign in to the official Model Context Protocol (MCP) Registry (in preview), cannot currently publish to an organization namespace. It authenticates against a GitHub App, and GitHub App user tokens cannot read organization memberships. GitHub returns an empty list, so the registry sees no owned organizations and grants only the personal namespace. The limitation applies to everyone, whatever their organization role and whether or not their membership is public. It is tracked as issue #1468 in modelcontextprotocol/registry.